Lift status, snowmaking schedules and grooming logs at a ski resort are all exposed by one Model Context Protocol (MCP) server with no public address. The operations developer wants an assistant to query it but would rather not maintain a tunnel or open an inbound port.

With Claude Managed Agents (beta) and a self-hosted sandbox, he can skip the MCP connector, which connects from Anthropic's side. Instead, the worker running in his sandbox becomes the MCP client, and each of the server's tools is declared on the agent as a custom tool, meaning a tool that his own code runs. Nothing outside the resort's network has to connect in to the server.

Data still travels to Anthropic. It receives the tool definitions declared on the agent, the input of every call, and whatever result the worker posts back.